Protected health information (PHI) needs its own home on Claude Platform on AWS: a separate organization with HIPAA readiness enabled. It must stay out of every workspace where the beta feature Enterprise Frontier Safeguards is on. The reason is that this feature falls outside your Business Associate Agreement (BAA) and is not among the HIPAA-eligible services.